**Where extended thinking helps**

Extended thinking, the Claude feature that produces step-by-step reasoning before the final answer, is useful for hard problems. It helps with math and multi-step logic, with debugging code, and with regulatory analysis. It also helps with anything that involves trade-offs or comparing options, such as planning a road trip that weighs weather against drive time. On Claude Opus 5, thinking is adaptive and on by default.